**After a successful approve call on a connector request, what exactly has changed? I want my audit job to check the right fields.**

A successful Approve Connector Request call (`POST /v1/organizations/connector_requests/{directory_connector_id}/approve`, in the beta Connectors API for Claude Enterprise) leaves three things to check. First, every member who was waiting is approved, with the calling Admin API key as `resolved_by` and one new `resolution_id` shared across them. Second, any Connector Request Block on the connector, the setting that prevents members from asking for it, is removed. Third, `connector_id` on the returned Connector Request holds the ID of the enabled Connector, prefixed `mcpsrv_`. The block removal matters if you blocked the connector on purpose, because approval clears it as part of the same call.